**`has_more`, `next_page` and `page` in List RBAC Role Permissions**

`has_more` and `next_page` are the pagination fields in the response of the Claude API's List RBAC Role Permissions endpoint (`GET /v1/organizations/rbac_roles/{rbac_role_id}/permissions`, Claude Enterprise organizations only), which lists what a role-based access control role grants. `has_more` is a boolean that indicates whether more results exist beyond the current page. `next_page` is either an opaque cursor string or null. To continue, a client sends that string as the optional `page` query parameter on its next request.

```bash
curl "https://api.anthropic.com/v1/organizations/rbac_roles/$RBAC_ROLE_ID/permissions?page=$NEXT_PAGE" \
    -H 'anthropic-version: 2026-10-21' \
    -H "Authorization: Bearer $ANTHROPIC_API_KEY"
```